**Q: Can I turn off Anthropic Human Review today and attach the customer's bucket tomorrow? I prefer small, separate changes when enabling EFS.**

Keep those two together. When you turn on Enterprise Frontier Safeguards (EFS) in a workspace already linked to a customer, one Admin API request attaches the bucket and turns off Anthropic Human Review. In that request, set `transcripts_storage` to the same bucket as `safeguards_storage`.

If the request returns `baa_confirmation_required`, create a new linked workspace in the Claude Console instead.

The piece that you can split off is the customer's key, which may go in a later request as long as no request passes through the workspace before the key is attached. None of this applies to a workspace on Legacy zero data retention, where EFS can't be turned on.